To learn which MCP server failed to connect in Claude Code and read the full error message, set `OTEL_LOG_TOOL_DETAILS=1`. That setting adds `server_name` and `error` to the OpenTelemetry event `claude_code.mcp_server_connection`. Without it, the event still reports a `status` of `"failed"`, `"connected"` or `"disconnected"`, an `error_code` for failures, and the attempt's length in `duration_ms`. It also shows whether a plugin provides the server (`is_plugin`), the `transport_type` (for example `"http"`, `"sse"` or `"stdio"`), and the `server_scope` (for example `"local"`, `"project"` or `"user"`).